A block in Claude's response that begins with a star and the word "Insight" and is framed by horizontal lines has a recognizable shape:

```
★ Insight ─────────────────────────────────────
[2-3 key educational points about the code]
─────────────────────────────────────────────────
```

Between the header line and the closing line sit 2-3 key educational points about the code being worked on. This insight box is the output format of the Explanatory Output Style plugin from the Claude marketplace.